# How to run every Claude Code subagent on Haiku

Claude Code can apply a single model to all of its delegated workers: subagents, teammates, and workflow agents. The feature needs Claude Code v2.1.257 or later and uses two environment variables together.

**1. Set both variables.** Put them in the `env` block of a Claude Code settings file:

```json
{
  "env": {
    "CLAUDE_CODE_SUBAGENT_MODEL": "haiku",
    "CLAUDE_CODE_SUBAGENT_MODEL_FORCE": "1"
  }
}
```

The first variable names the model and the second enforces it. Do not stop at the first one: `CLAUDE_CODE_SUBAGENT_MODEL` on its own leaves the built-in Explore and Plan subagents on their usual model.

**2. Confirm the result.** While a subagent is running, run `/tasks`. Each subagent's row shows the model it runs on, plus its effort level if one was set for that subagent. This display requires Claude Code v2.1.242 or later.

**3. Know what the force variable turns off.** As long as `CLAUDE_CODE_SUBAGENT_MODEL_FORCE` is on, Claude Code disregards the `model` field in every subagent definition, so a custom subagent with `model: opus` also runs on Haiku under the settings above. Claude also loses the ability to pass a model when it starts a subagent.

**4. Expect two exceptions.** These keep running on the model of their parent conversation even with forcing on:

- A fork.
- A skill that runs in a subagent with `model: inherit`.